**How `CLAUDE_CODE_SHELL_PREFIX` invokes a wrapper**

`CLAUDE_CODE_SHELL_PREFIX`, the prefix that wraps shell commands spawned by Claude Code, can be a bare executable path. With the value `/path/to/logger.sh`, each command runs like this:

```bash
/path/to/logger.sh '<command>'
```

The command line arrives as a single shell-quoted argument in `$1`, so the wrapper must re-evaluate it with a shell:

```bash
exec bash -c "$1"
```

A wrapper that treats `$1` as a bare executable path breaks stdio MCP servers that pass arguments, such as `npx -y <package>`.